At 7 a.m. a Python job boots the chat assistant for a bike-rental shop. The developer wants the fleet and pricing instructions ready before the first customer types, and isn't sure what to put where a customer message normally goes.

Pre-warming the prompt cache with the Anthropic Python SDK takes one Messages API call: zero output tokens, a `cache_control` breakpoint on the system block, and a placeholder message.

```python
client = anthropic.Anthropic()

prewarm = client.messages.create(
    model="claude-opus-5-6",
    max_tokens=0,
    system=[
        {
            "type": "text",
            "text": "Fleet and pricing instructions...",
            "cache_control": {"type": "ephemeral"},
        }
    ],
    messages=[{"role": "user", "content": "warmup"}],
)
print(prewarm.stop_reason)  # "max_tokens"
print(prewarm.content)  # []
```

Any string with non-whitespace content serves as the placeholder, so a string of spaces does not qualify. The model reads it but never answers it. A cache write is charged if the prefix isn't already cached.